`skills` is an array on an agent in Claude Managed Agents (beta) that attaches skills, the filesystem-based resources carrying domain expertise. C# and Go name it `Skills`. It is one of two delivery routes; the second loads skills from a GitHub repository mounted on the session. Amazon Bedrock works differently: agents there get skills from folders and use neither the Skills API nor a GitHub repository.